One backend at a logistics company runs two jobs on Claude Fable 5.2 (`claude-fable-5-2`): tagging incoming shipment notes, and producing a quarterly analysis of delivery routes. Both jobs use identical settings, and the team wishes the tagging were quicker and cheaper while the analysis stayed thorough.

The effort parameter is the control for this. Claude Fable 5.2 always uses adaptive thinking, meaning the model decides how much to think, and effort steers that decision. It governs three things together: thinking depth, latency, and cost.

On the Claude API, effort defaults to `high` for Claude Fable 5.2, so a request that doesn't set it runs at that level. The team should choose a level for each workload: one for shipment tagging and, separately, one for route analysis. Turning thinking off for the simple job isn't available on this model, which leaves effort as the way to control depth.